# Worked example: one counter, two apps

The `hello-tabs` mod for Claude Code draws a pane with tabs. Its second tab has a button, keyed `more`, that raises a count and saves it with `$.store`. This TypeScript test, run with `claude plugin test`, checks the pane in the terminal and in the Desktop app.

```typescript
import { expect, test } from 'claude-code/testing'

const PANE = {
  plugin: 'hello-tabs',
  component: 'Pane',
  requestId: 'hello-tabs',
  viewport: { columns: 100, rows: 30 },
  props: {
    title: 'Hello tabs',
    isFocused: true,
    bodyColumns: 60,
    placement: 'inline',
    scroll: { offset: 0, bodyRows: 10 },
    view: {},
  },
} as const

test('the second tab counts presses and saves the count', async ($, on) => {
  const saved = new Map<string, unknown>()
  on('store.get', ($, e) => ({ value: saved.get(e.key) }))
  on('store.set', ($, e) => {
    saved.set(e.key, e.value)
    return { value: undefined }
  })

  for (const surface of ['terminal', 'desktop'] as const) {
    const ui = await $.ui.mount({ ...PANE, surface })
    await ui.press({ key: 'tab-two' })
    await ui.press({ key: 'more' })
    expect(await ui.find({ type: 'Text', text: /^Count: \d+$/ })).toBeDefined()
    await ui.unmount()
  }

  expect(saved.get('count')).toBe(2)
})
```

**The store.** The two `on` calls are stubs, functions that answer in Claude Code's place. They back `$.store` with a `Map`, so whatever the mod writes stays readable for the last assertion.

**The loop.** `surface` tells `$.ui.mount` which app to draw for. Each pass mounts the pane, exercises it, and unmounts it.

**The presses.** `press` takes the key of a `Button`. The first call switches tabs and the second raises the count.

**The match.** `find` returns the first element that fits, or `undefined`. Its `text` accepts a string or a regular expression, and the pattern here fits both passes even though the number differs between them.

**The total.** The expected value is `2` because both mounts run against one loaded module. The desktop pass continues from the count the terminal pass left, so one press in each app adds up to two.